**The housekeeping in one run of `patch_artifacts.py`**

In the Claude Security plugin for Claude Code, `patch_artifacts.py` renders a fix job's products into `<report dir>/patches/`. It works from the patch working ground, `<report dir>/.claude-security-run/patch-<ts>/`. Besides rendering, it does housekeeping during the run and a cleanup at the end.

**During the run**

- *Stale products go.* Any `F<n>.patch` or `F<n>.md` that an earlier run left behind, and that the script did not write this time, is removed. The folder therefore always matches its index. A finding that earned a patch before and is declined now keeps no stale, unlisted patch. Other files in the folder are never touched.
- *The report directory is fenced.* If it has no `.gitignore`, the script adds one containing `*`, so that a stray `git add` never sweeps a suggested patch into a commit.
- *Patches are validated.* Each written patch gets a read-only `git apply --check` against the user's repository, and the result is recorded. One that no longer applies cleanly is reported, never dropped, since it was built against the recorded revision and the working tree may simply have moved.

**At the end, in order**

1. Every scratch workspace, named `scratch-F<n>`, is removed.
2. The `patch-<ts>` directory itself is removed, along with `patches.json`, the prepared `findings/` and the raw diffs.
3. The `.claude-security-run/` directory above it is removed when nothing else remains in it.

Each of these removals is fenced to that exact layout. A path that cannot be removed produces a printed warning and never fails the run.

**Afterwards**

A fix run leaves only the `patches/` products behind.